After the federation rule and service account exist in the Claude Console, their IDs go into the `env` block of the GitHub Actions job that uses Workload Identity Federation (WIF) with the Claude API. The rule's `fdrl_...` ID becomes `ANTHROPIC_FEDERATION_RULE_ID`, and the service account's `svac_...` ID becomes `ANTHROPIC_SERVICE_ACCOUNT_ID`. Your organization's UUID belongs in `ANTHROPIC_ORGANIZATION_ID`. If the rule spans more than one workspace, a `wrkspc_...` ID in `ANTHROPIC_WORKSPACE_ID` is mandatory. These four sit beside the token path, `ANTHROPIC_IDENTITY_TOKEN_FILE`.

```yaml
jobs:
  call-claude:
    runs-on: ubuntu-latest
    env:
      ANTHROPIC_FEDERATION_RULE_ID: fdrl_...
      ANTHROPIC_ORGANIZATION_ID: 00000000-0000-0000-0000-000000000000
      ANTHROPIC_SERVICE_ACCOUNT_ID: svac_...
      ANTHROPIC_WORKSPACE_ID: wrkspc_...  # required when the rule covers multiple workspaces
      ANTHROPIC_IDENTITY_TOKEN_FILE: /tmp/gha-jwt
```